Taking the SpecSheriff plugin out of a repository does not touch the project's specification, which stays as it was. What goes are SpecSheriff's settings, its git hooks and the plugin declared for every clone. This undoing of the setup performed by the spec-init skill is the job of another skill in the Claude marketplace plugin, named spec-remove.